Getting agreement on a direction before anyone commits to building it, working through early ideas and collaborating with others are the jobs Anthropic designer Nate Parrott assigns to Claude Design. Production software is a separate matter in his view. For code that will actually ship, he tells people to use Anthropic's coding tool, Claude Code.